**Q: I called the endpoint that lists everyone's effective spend limits and got a 400 with `organization_type_not_supported`. We use Claude Console. What's wrong?**

Your organization type is the cause. List Effective Spend Limits in the Claude API (`GET /v1/organizations/spend_limits/effective`), which reports each member's effective spend limit and period-to-date spend, is supported for Claude Enterprise organizations only. Claude Console organizations are not supported.

`organization_type_not_supported` is the one error code specific to this endpoint, and it is returned with HTTP status 400. Changing query parameters such as `limit` or `period[]` does not alter which organization types the endpoint accepts, so the call has to be made for a Claude Enterprise organization.